**Q: When streaming a text reply from Claude on Amazon Bedrock, can the events show up in any order? A colleague says that `metadata` comes first.**

Your colleague has it backwards: `metadata` comes last. For a text response, the events that `converse_stream` yields always arrive in a predictable order:

1. `messageStart`
2. Multiple `contentBlockDelta` events, which contain the generated text
3. `contentBlockStop`
4. `messageStop`
5. `metadata`

The stream therefore opens with `messageStart`, delivers the text in chunks through the `contentBlockDelta` events, and follows them with the two stop events before `metadata` closes the sequence. You can watch this order yourself in Python by looping over `response["stream"]`, where `response` is the result of the `converse_stream` call, and printing each event.